`templates/pre-meeting-template.md` is the document skeleton for the client review prep doc built by the pre-meeting skill in Anthropic's Claude for Financial Advisors plugin. The file sits in the skill's own folder, and the skill directs Claude to read it before writing the doc. Its section headings and line labels are to be kept as written, so Claude fills in the content without renaming them.